Before lunch, a developer testing a sailing-weather briefing tool ran `az account get-access-token` and pasted the result into a config file. After lunch, Claude in Microsoft Foundry answers the same requests with `401 Unauthorized`, although no code changed.

The pasted value is a Microsoft Entra ID access token, and such tokens typically expire after 1 hour. With Entra ID authentication, a `401 Unauthorized` is a reason to confirm that the token is valid and still current. Obtaining a new one addresses expiry. Anthropic's Python SDK also accepts a token provider, so no token has to be pasted:

```python
from anthropic import AnthropicFoundry
from azure.identity import DefaultAzureCredential, get_bearer_token_provider

token_provider = get_bearer_token_provider(
    DefaultAzureCredential(), "https://ai.azure.com/.default"
)

client = AnthropicFoundry(
    resource="example-resource",  # your resource name
    azure_ad_token_provider=token_provider,
)
```